Gabriel, a consultant with several client repositories on one laptop, opens Claude Code's session picker with `claude --resume` and can't see the conversation he had yesterday. He isn't sure which project or worktree it was in.

By default, the picker lists sessions from the current worktree, plus ones that added the current directory with `/add-dir`. Three shortcuts change the scope:

* `Ctrl+A` shows sessions from all projects on the machine. Pressing it again returns to the current repository.
* `Ctrl+W` shows sessions from all worktrees of the current repository. A second press returns to the current worktree. It is shown only in multi-worktree repositories.
* `Ctrl+B` filters to sessions from the current git branch, and pressing it again shows all branches.

Since Gabriel doesn't know the project, `Ctrl+A` is the one to try.